Fewer stored keys mean fewer credentials that can reach a Claude Console organization's IP allowlist through the beta Admin API. Go through what you hold: unused keys should be deleted, even Console Admin API keys that predate your use of these endpoints, and keys still in service belong in a secrets manager. If the automated job that manages the list runs on a platform with an identity provider, it can skip the stored key and use a short-lived token through WIF.